**Starting Sonnet 4.6 at 1M tokens on Pro, Max, or Ultra**

A Pro, Max, or Ultra subscriber who wants Sonnet 4.6 with 1 million tokens of context in Claude Code chooses it when launching the session. Usage credits are needed, because none of these subscriptions includes the larger window for Sonnet 4.6. Pass the full model name, ending in `[1m]` and wrapped in quotes, to the `--model` flag:

```bash
claude --model 'claude-sonnet-4-6[1m]'
```